The Update Plugin endpoint (`POST /v1/organizations/plugins/{plugin_id}`) in the Claude Enterprise Plugins API can fail with HTTP 503 in organizations that have content scanning enabled. This happens when the scan outcome of the requested Plugin version cannot be read at that moment. The 503 is retryable, so the request can be sent again. It differs from the 409 `scan_pending` for a scan still processing and from the 400 `scan_failed` for a version that did not pass.